The Customer.io connector's listing in the Claude marketplace suggests four prompts to try with Claude. They are "Analyze last month's welcome automation performance," "Build a segment of users inactive for 90 days," "Draft a re-engagement email and QA it," and "Why did deliveries drop this week?" The set touches on automation analysis, segment building, email drafting, and delivery diagnosis.